Every principal except `arn:aws:iam::804820989669:role/anthropic-storage-broker-transcripts` is refused when it tries to start a transcript-removal session on a Claude Platform customer's Enterprise Frontier Safeguards (EFS) S3 bucket. Such a session may list object versions under `transcripts/*` with `s3:ListBucketVersions` and erase them with `s3:DeleteObjectVersion`. The transcripts role recognizes it by its source identity, a job label set on the session, which reads `anthropic-efs-transcripts-removal`. This trust statement enforces the limit:

```yaml
- Sid: OnlyNamedRolesMayRemove
  Effect: Deny
  Principal: {"AWS": "*"}
  Action: sts:AssumeRole
  Condition:
    ArnNotEquals:
      aws:PrincipalArn: ["arn:aws:iam::804820989669:role/anthropic-storage-broker-transcripts"]
    StringEquals:
      sts:SourceIdentity: anthropic-efs-transcripts-removal
```